**Getting JSON from Claude through prompting alone**

Developers who want dependable JSON from Claude using only prompts and a little parsing code, with no constrained sampling involved, can follow a worked Python example in the Claude Cookbook. Alex Albert wrote it, it dates from March 3, 2024, and its title is "Prompting Claude for 'JSON mode'". One caveat applies: the prefill step, which ends a request with an assistant message, is accepted only by the legacy Claude Haiku 4.5. Output guaranteed to match a JSON schema on current models comes from structured outputs (`output_config.format`).